**The `anthropic.usage.cache_creation.*` attributes**

`anthropic.usage.cache_creation.ephemeral_5m_input_tokens` counts the tokens written to the 5-minute prompt cache, and `anthropic.usage.cache_creation.ephemeral_1h_input_tokens` counts those written to the 1-hour cache. Both are integer OpenTelemetry attributes found only on the spans for Messages API requests. On the Anthropic SDK's span for a streaming response, each one includes only the tokens written before the first output token.